Impressions, the number of times an ad showed, should never be the headline figure in a read of an ad account, since they reward cheap, worthless audiences. The lead number should be cost per closed job if the business's CRM (customer relationship management system) can provide it, and cost per result where tracking is in place. Claude is given this instruction by the diagnostics reference of the ad-manager skill, one of the skills in Anthropic's Small Business plugin.